"Dogfood your products" is one of the best practices that the Cresta team shared in Anthropic's October 5, 2026 article about Conductor, Cresta's agent builder on the Claude Agent SDK. Dogfooding means using your own product inside the company. Cresta did this with Conductor, which ran as an internal tool first. It only became a product once its output matched what an engineer with deep AI expertise would build.